**Troubleshooting guide: symptoms and fixes from the lbo-model skill**

Anthropic's financial-services repository on GitHub includes the lbo-model skill in its model-builder plugin. The skill catalogs common errors in Excel LBO (Leveraged Buyout) models, and each one can be traced from its symptom.

**An input changes and the results stay put.** Calculated values were hardcoded. The fix is always to use formulas that reference the cells holding the inputs.

**Formulas point at the wrong cells after being copied.** Verify every link and apply appropriate $ anchoring.

**The model cannot calculate.** A circular reference is the listed cause. Basing interest-type calculations on beginning balances breaks the circle.

**A balance is negative where that is impossible.** The model is paying or using more than is available. MAX(0, ...) or MIN functions keep the amount in bounds.

**Two totals that should match differ.** One item has to be the plug, meaning it is calculated as the difference.

**A roll-forward opens at a figure other than the prior close.** Check the links between periods.

**Additions behave like subtractions, or the reverse.** The sign convention is inconsistent, and the template's convention should be followed everywhere.

**Every cell of a sensitivity table shows the same number.** The formula is not varying with the row and column inputs. It needs mixed references, for example `$A5` for the row input and `B$4` for the column input. After the repair, the skill's checklist expects each data cell to contain a formula instead of a typed number, to display a different value, and to move in the expected direction, such as IRR (internal rate of return) rising with a higher exit multiple.